Before your monitoring code alerts someone about an idle Claude Managed Agents (beta) session, it can check whether the session needs a response from your side. Sessions go idle for various reasons, and the `session.status_idle` event distinguishes the case where you must act. That case is marked by `stop_reason.type` having the value `requires_action`. To see exactly what is pending, read the list in `stop_reason.event_ids`.